**`evaluated_permission` can be absent on two deployments**

`evaluated_permission` is the field a Claude Managed Agents client checks before running a custom tool. On Amazon Bedrock, and on a self-hosted Claude Managed Agents server, an agent's `agent.custom_tool_use` events omit it if none of that agent's custom tools has a `permission_policy`. Setting the policy on at least one custom tool of the agent prevents the omission, for example:

```json
"permission_policy": { "type": "auto" }
```